The "Record by record" table in `erp-connectors.md`, a shared file of the Claude for Manufacturing plugin, maps each kind of record the plugin reads to its Oracle NetSuite record, its Infor M3 call and the M3 fields used. One row, for instance, pairs receipts with NetSuite's `itemreceipt` and M3's `PPS200MI_LstReceiptsByPO`. The table also sets a limit: "The only M3 calls a skill may make are the ones in this table."